A developer studying the TRES Finance plugin for Claude Code notices that suggested rollup rules get vetted before a user sees them. He looks for the place where the candidates are handed to the checker as parameters and finds none.

That hand-off does not exist. In Mode A, the tres-rollup-review skill acts as a pre-create quality gate, and tres-rollup-rules, the skill that proposes rules, invokes it via the Skill tool. The review instructions load into the same context that already holds the candidate rule objects. The candidates are not passed as arguments because they are already in the conversation above.

From there the skill tells Claude to iterate the candidates one at a time, run its checks on each, and produce one verdict line per candidate. Once the verdicts are written, control returns to tres-rollup-rules at Step 2.5.